**How the MCP Inspector warns about secret storage**

Secrets held only in memory by the MCP Inspector web client are lost on restart, and the interface flags that. It likewise flags secrets kept in a file that is unencrypted, loosely permissioned or unreadable. The warning shows up in a dialog footer that otherwise just names the current secret store. Look for that footer in the **Add / Edit / Clone server** dialogs, in **Client Settings** and in **Server Settings**.